A fashion label's designers drop lookbook PDFs, fabric photos and sizing spreadsheets into claude.ai projects, and a developer wants those uploads pulled into the brand's asset library.

For Claude Enterprise organizations, the Claude Compliance API lists what is attached to a project, and file uploads of this kind appear with `type` set to `project_file`. Pass such an entry's `id` to the Download file content endpoint to fetch the content.

The ID prefix varies. It is normally `claude_file_`, as in `claude_file_01UaT9wBcDfGhJkLmNpQrSv7`. In the new projects experience, where a project is one ongoing conversation that Claude coordinates, the prefix is `claude_proj_file_`. A filter that matches only `claude_file_` would skip those uploads, so select on `type`. The other shape, `project_doc`, is plain text with its own endpoint. Authenticate with a Compliance Access Key holding `read:compliance_user_data`; Admin API keys receive 403 Forbidden.